**Q: I'm new to all this. Claude Code just closes when I launch it, with no message at all. A coworker with the same old laptop setup sees "Node version not supported". Are these related?**

They can be the same problem. Claude Code requires Node 18 or later, and an older Node shows up either as the "Node version not supported" error or as a silent crash on launch. Check which version you have:

```bash
node -v
```

If the number is below 18, install a current version with nvm:

```bash
nvm install --lts
```

Alternatively, install Claude Code with its native installer, which bundles its own runtime and avoids the Node version issue.